A 400 from `https://api.anthropic.com/v1/compliance/organizations/{organization_id}/security_posture`, where Claude Platform's Compliance API serves Security posture results, can be caused by a query parameter or by a missing header. If the URL has no query string, inspect the headers next. Sending the Compliance Access Key alone is not sufficient, because the version header is mandatory too. In cURL, with the value used in Anthropic's example, the line to add is:

```bash
-H "anthropic-version: 2026-10-21"
```